Devon is designing a database table to record each instruction package that his accounting-software team uploads to Claude. He needs to know what comes back from the upload so that he can choose the columns.

A successful call to the Claude API's Create Skill endpoint (`POST /v1/skills`, in beta) returns a `BetaSkill` object with seven fields: `type`, `id`, `created_at`, `updated_at`, `display_name`, `latest_version_id` and `source`. The `type` is always `"skill"`, so Devon skips storing it. The two time fields are ISO 8601 timestamps, one for when the Skill was created and one for when it was last updated. A 200 response looks like this:

```json
{
  "id": "skill_01JAbcdefghijklmnopqrstuvw",
  "created_at": "2024-10-30T23:58:27.427722Z",
  "display_name": "display_name",
  "latest_version_id": "latest_version_id",
  "source": {
    "type": "custom"
  },
  "type": "skill",
  "updated_at": "2024-10-30T23:58:27.427722Z"
}
```